A developer building a warehouse inventory assistant has a dozen custom tools and keeps writing wrapper code to decide which ones load, who may invoke them, and whether arguments are valid. The Claude API covers these concerns with optional properties on entries in the request's `tools` array, user-defined tools included:

- `cache_control` sets a prompt-cache breakpoint.
- `strict` makes tool names and inputs follow your definitions.
- `defer_loading` loads the tool on demand through tool search.
- `allowed_callers` restricts who can call the tool.
- `input_examples` supplies sample input objects.
- `eager_input_streaming` turns on fine-grained input streaming.

Support differs by property. `eager_input_streaming` works only on user-defined tools, `input_examples` is unavailable on server tools (those running on Anthropic's infrastructure), and the wait tool accepts only `cache_control`. The inventory assistant's own tools can use all six, apart from two barred pairings: `defer_loading: true` with `cache_control`, and `strict: true` with a code execution caller.